WebMCP Evaluator is a plugin listed in the Claude marketplace. It reviews one public HTTPS page and returns what its listing calls an "actionable, detailed review and build plan" for making that page ready for AI agents. According to the listing, the plan is drawn from the content of the page under review, "not generalized advice." The input has two conditions: the page must be public, and it must be an HTTPS page.